A software vendor's finance analyst already sees Claude cost per cost code, but she asks a follow-up: how much of each total came from claude.ai projects, as opposed to standalone chats and coding sessions? The developer behind the reporting job needs to split the figure.

The Usage and Cost Analytics API answers this with a second grouping dimension. Starting from a report with chat and session tags, the labels on work outside projects, add `claude_project_id` beside the tag. In the Python SDK's `client.beta.organization.analytics.cost.list` call:

```python
group_by=["tags.claude_apps[cost_code]", "claude_project_id"]
```

For each tag value, add up the rows that have a project ID; that sum is the part from projects. Substitute your own tag key for `cost_code`, and check the limits on grouping by `tags.claude_apps` before adding a dimension. This report type is in beta for eligible Claude Enterprise organizations.